**Briefing: the Base44 session at Code w/ Claude 2026**

*What it is.* "From one person to 80: Scaling a hypergrowth engineering org with Claude Code" is a session from Code w/ Claude 2026. Its subject is the company Base44 and how that company scaled its engineering organization with Claude Code. The talk is organized around phases of growth, and its description says it goes deep on the patterns at each phase. The session page on claude.com offers a recording.

*The company's story.* In the account given by the session description, Base44 began with a single engineer and moved into hyper-growth. Three developments mark that path. Wix acquired the company. A wave of new engineers arrived and was absorbed. After that, the team shipped at a pace the description calls "faster than any reasonable hiring plan could carry."

*Where Claude Code fits.* A bottleneck is the point in a process that limits how fast everything else can move. The description names three different ones that Base44 faced and credits Claude Code with keeping the team moving through them:

1. Ramping new engineers, meaning bringing recent arrivals up to speed.
2. Compressing the experiment-and-validate cycle, the loop of trying something and checking whether it works.
3. Keeping the lights on, meaning keeping things running, as the surface area grew.

*Whose claims these are.* The growth story and the credit given to Claude Code both come from the description of the session.